# Voice dictation in the Claude Code CLI

Voice dictation lets a Claude Code user speak a prompt rather than type it. Words are transcribed live into the prompt input, which means one message can be partly spoken and partly typed. There are two recording styles. In hold mode you keep a key pressed while you talk. In tap mode you press once to begin and once more to send.

The `/voice` command controls the feature. With no argument it toggles dictation on or off and leaves the current mode unchanged. `/voice hold` and `/voice tap` enable dictation in the named mode, and `/voice off` disables it. Enabling dictation runs a microphone check. On macOS, that check brings up the system's microphone permission prompt for your terminal if the permission has never been granted.

## Where transcription happens

Your machine records the audio but does not process it. The recording streams to Anthropic's servers, which transcribe it. The speech-to-text service works only when you authenticate with a Claude.ai account. It is unavailable when Claude Code is configured with an Anthropic API key directly, Amazon Bedrock, Google Cloud's Agent Platform, or Microsoft Foundry.

Although the work happens on Anthropic's side, transcription consumes no Claude messages or tokens, and it does not count toward the limits that `/usage` displays.

## Vocabulary

Both modes use transcription tuned for programming terms, so `regex`, `OAuth`, `JSON`, and `localhost` come through correctly. Claude Code also supplies the current project name and git branch name as recognition hints without any setup.